Running nothing but organization-deployed hooks in Claude Code is the job of `allowManagedHooksOnly`, a key limited to the organization's managed settings. A different control caps the URLs that HTTP hooks are able to target: `allowedHttpHookUrls`. That URL limit can be written in `~/.claude/settings.json`, `.claude/settings.json`, `.claude/settings.local.json` or managed settings.